Monitors, heartbeats, metric expressions, error issues and releases each have a creation tool named after them in one Claude marketplace plugin. In that order, the exact identifiers are `create_monitor`, `create_heartbeat`, `create_metric_expression`, `create_error_issue` and `create_release`. They are listed by the Better Stack plugin for Claude, whose description includes managing uptime monitors and querying logs and metrics in natural language.